Priya, a tax preparer, totals the units across a client's tax lots and gets a number that does not match what the assets screen shows for the same wallet. She suspects a data error and nearly files a support ticket.

The tres-report-advisor skill in the TRES Finance plugin for Claude Code says such a gap is expected. The Cost Basis Stack report (`COST_BASIS_STACK_PER_ACCOUNT`) shows lot-level inventory, meaning the individual tax lots, and does not show the wallet's current balance. Its quantity can therefore differ from the Assets UI without anything being wrong. For the current balance, the skill names Asset Balances (`RAW_BALANCES`) as the source of truth. Priya keeps the Cost Basis Stack for lot work and checks holdings in Asset Balances.